**`./mcp-publisher login github-oidc`**

`./mcp-publisher login github-oidc` authenticates a GitHub Actions job to the MCP Registry (currently in preview) using OIDC, short for OpenID Connect. This is the recommended authentication method for workflows that publish a Model Context Protocol server. The job must be granted `id-token: write`, which OIDC authentication requires, and the example also sets `contents: read`.

```yaml
permissions:
  id-token: write # Required for OIDC authentication
  contents: read
```

```yaml
- name: Authenticate to MCP Registry
  run: ./mcp-publisher login github-oidc
```